`builtinBrowserDefaultDomainPolicy` set to `block` changed in Claude Desktop v20.12914.0 (2026-12-31). Under that policy, sites listed in `builtinBrowserAllowedDomains` now opened for Claude even if `allowedEgressHosts` left them out. Where `allowedEgressHosts` does list hosts, the pages of those sites load pictures, files, and frames only from addresses that the administrator allows, and this holds when a user opens them as well. In the Enterprise Admin Console, the allowed and blocked sites come from the site permissions that Claude in Chrome uses too.